Over $35k a year is what dbt Labs saves by no longer needing separate AI tools. An estimated 10 minutes per search, across 300 queries each day, is the saving at Remote, and 35% less time spent searching for information is the estimate given by Osaka Gas. All three companies are customers of Notion, and the figures appear in Anthropic's case study on how Claude powers Notion's AI features.